Recording response time under a key like `latency` or `duration` leaves it out of the default performance column in a `/claude-api build-eval` report, because the full viewer matches key names exactly. On a `results.jsonl` row, the time belongs in `latency_s`, tool activity in `tool_calls` and search activity in `web_searches`. Token counts go in a `usage` object containing `input_tokens`, `output_tokens`, `cache_read_input_tokens` and `cache_creation_input_tokens`.